**Q: Once `/accessibility-review` comes back clean, we can skip testing with an actual screen reader, can't we?**

No, and the skill itself warns against that. The accessibility-review skill in Anthropic's Design plugin presents its WCAG 2.1 AA audit as a starting point. One of its tips is "Test with real assistive technology", followed by this caution: "My audit is a great start, but manual testing with VoiceOver/NVDA catches things I can't." VoiceOver and NVDA are the screen readers it names. A clean audit report from the skill therefore does not replace manual testing with those tools, since that testing finds problems the audit cannot.